A company whose product runs on Claude may want to give some of its own customers zero data retention (ZDR) on Covered Models. Two conditions come with that. First, the company must be an eligible platform operating under terms it has agreed with Anthropic. Second, requests made for the ZDR-eligible customers cannot be mixed in with everyone else's, so the company sends them through a separate workspace, which it sets up in the Claude Console under the Legacy ZDR procedure.